To find which parent channel supplies a Claude Tag setting, look for an identifier that begins with `slch_`. The Anthropic Terraform provider returns it as a read-only string named `slack_channel_id`, the same field name used at the ordinary channel level, but here it identifies the parent channel. In the `anthropic_beta_claude_tag_slack_workspaces` data source, this string is the sole field of the level found under `items.sources.environment_id`, `items.sources.guest_policy` and `items.sources.instructions` as `slack_parent_channel`.